Non-interactive mode in Claude Code is a case where the auto mode classifier charge notice ("this session isn't eligible") can't wait for an answer. In such cases the session simply goes on in auto mode. One warning applies on v2.1.337 or later: if the API has stopped accepting the classifier requests that Claude Code makes itself, Claude Code can deny the actions that auto mode would otherwise check.